**Which call leaves no memories and no history behind?**

Removing a single memory in Claude Managed Agents (beta) keeps that memory's versions, because versions belong to the store. Only at the store level does one call take away the container, all of its memories and all of its versions together, with no way back. Export through the API any versions worth keeping before making it. The endpoint, exposed as `client.beta.memory_stores.delete()` in Python and `client.beta.memoryStores.delete()` in TypeScript, is:

```
DELETE /v1/memory_stores/{memory_store_id}
```